**`context_window.used_percentage` in a Bash status line for Claude Code**

`context_window.used_percentage` is the field in Claude Code's status line JSON that reports context usage. A Bash script can turn it into a whole number with `jq` and `cut`. The `// 0` operator supplies a fallback when the value is null, and `cut -d. -f1` keeps only the part before the decimal point. In a local session the percentage is relative to the auto-compact window, or to `context_window_size` when auto-compact is off. Before v2.1.336 it was relative to `context_window_size`.

```bash
input=$(cat)
PCT=$(echo "$input" | jq -r '.context_window.used_percentage // 0' | cut -d. -f1)
```